Duvo's plugin for Claude has tools for Clarity, the name under which processes appear in a Duvo workspace. Four of them create something: `createClarityProcess`, `createClarityProcessLabel`, `createClarityProcessLink` and `createClarityLandscapeNode`. Another, `assignClarityProcessLabels`, is named for assigning labels to processes. The plugin's Claude marketplace listing says that users can pull up Clarity processes once their workspace is connected.